Common languages, databases, and utilities are already in place when a session opens in a Claude Managed Agents (beta) cloud environment. They sit inside a fresh Linux container, hosted on infrastructure that Anthropic manages and allocated to that one session. The agent executes its commands and handles its files there. This container is the cloud form of what the product calls a sandbox, its general term for the isolated workspace in which an agent operates.